What does Anthropic retain in the gap between assigning a bucket and the change taking effect? For most workspaces moving to customer-owned storage in the Enterprise Frontier Safeguards (EFS) beta, Sealed Safety Data might go to Anthropic-managed storage during that gap. One case on Claude Platform differs, and there Anthropic keeps no more of the workspace's data than its previous arrangement did. It applies when the workspace already exists, the bucket is its first, and the workspace is on Legacy Zero Data Retention (ZDR).